An administrator reviewing her team's Claude Code traffic on Amazon Bedrock sees requests to Opus 5, though she never permitted it. They come from developers working in auto mode on a Fable model.

Auto mode sends classifier requests, which have a default classifier model. In Claude Code v2.1.210 or later, when the `availableModels` allowlist excludes that default, the requests that would use it run on the session model instead, or on an Opus model in Fable sessions. On providers other than the Anthropic API, this Opus fallback doesn't consult the allowlist. It runs on the model set in `ANTHROPIC_DEFAULT_OPUS_MODEL`, or on Opus 5 when that variable isn't set. To control which Opus model handles those requests on Bedrock, she sets `ANTHROPIC_DEFAULT_OPUS_MODEL` to the one she wants.